**Tool names for working on forms in Claude**

For making something new, the tool names are `create_form`, `create_quiz` and `create_smart_pdf_form`. For other work on forms, they are `edit_form`, `clone_form`, `open_form_builder`, `display_form` and `assign_form`. Together these eight make up the form-building and editing tools of the Jotform connector, which its Claude marketplace listing presents as a way to create, edit and analyze forms directly inside Claude.